From an external terminal, Claude Code can link up with a VS Code or JetBrains IDE that is already running, with no manual step; the key behind this is `autoConnectIde`. Allowing `/ide` to install the IDE extension from such a terminal is governed by `autoInstallIdeExtension`. Look for these two global config keys in `~/.claude.json`, not in `~/.claude/settings.json`.